**Decision guide: which audit-xls scope to request**

The audit-xls skill, found in the earnings-reviewer plugin of Anthropic's anthropics/financial-services repository, lets the scope of a spreadsheet audit determine its depth. A user who names a scope gets that scope. When none is given, the skill tells Claude to ask, beginning with "What scope do you want me to audit?"

**Choose selection** when only the currently selected range is in question.

**Choose sheet** when the audit should cover the current active sheet and nothing else.

**Choose model** when the whole workbook needs review, including financial-model integrity checks such as balance sheet balance, cash tie-out, roll-forwards and logic sanity.

Some concerns don't call for the wider scope, because the formula-level checks run regardless of scope. Among those checks are:
- formulas pasted over with hardcoded values that still look like formulas
- circular references, whether deliberate or accidental
- cross-sheet links broken because the target cells moved or were deleted
- mismatched units or scale, such as thousands alongside millions, or a percentage stored as a whole number
- hidden rows or tabs, which could contain overrides or stale calculations

Questions about how the workbook is built do need model scope, since the structural review belongs to it alone. That review asks five things:
- Are inputs clearly kept apart from calculations?
- Is the color convention consistent? The skill cites blue=input, black=formula, green=link but accepts whatever convention the model uses.
- Do tabs follow a logical order, such as Assumptions → IS → BS → CF → Valuation (income statement, balance sheet and cash flow statement in the middle)?
- Do date headers agree across all tabs?
- Are units consistent between thousands, millions and actuals?